**Phase C and Phase D of initiating-coverage Task 5 compared**

The initiating-coverage skill belongs to the equity-research plugin in Anthropic's financial-services repository. Its Task 5 (Report Assembly) builds a Word report in phases, and two consecutive phases carry the financial and valuation content.

| | Phase C | Phase D |
|---|---|---|
| Report section | Section 3, Financial Analysis | Section 4, Valuation Analysis |
| Page range | 18-30 | 31-40 |
| Length | About 13 pages | About 10 pages |
| Words | 5-7K | 3-4K |
| Charts | 7-8 | 5-6 |
| Tables | 6-8 | 4-5 |

The main difference lies in where the prose comes from. Phase C requires new writing. Claude is told to read Task 2's Excel financial model with the XLSX skill, interpret the quantitative data in fresh analytical text, and create Word tables from the Excel data with the DOCX skill.

Phase D mixes copied analysis with inserted Excel data. For the written part, Claude uses the Read tool on Task 3's markdown file, `[Company]_Valuation_Analysis_[Date].md`, and finds the DCF (discounted cash flow) Analysis, Comparable Companies and Price Target sections by their headers. For the quantitative tables, it uses the XLSX skill on Task 3's valuation tabs, which were added to Task 2's model file.

The closing piece of Phase D shows the copying approach. Under the heading 'Price Target and Recommendation', Claude converts the Price Target text from Task 3's markdown into Word paragraphs. That text should include the final recommendation (BUY/HOLD/SELL), the price target with its percentage upside, key catalysts and key risks. The repository states that its agents do not make investment recommendations and that their drafts are for review by a qualified professional.